Can a new tool appear in a later request while the thinking blocks from earlier turns keep verifying? On the Claude API it can, if the tool is deferred and has not been referenced anywhere so far. Preserved thinking validates each replayed block against the conversation that preceded it (the prefix check), and an unreferenced deferred tool does not count as a change to that conversation. The setting that makes a tool deferred is `defer_loading: true`, written on the tool's definition.